**Q: Were Anthropic's Claude Fable 5.2 caching costs produced at some reduced effort level? I'm wondering if they apply to my untuned requests.**

No reduction was involved. Effort is one of the settings that trade cost for intelligence, and Claude Fable 5.2 defaults to `high` on the Messages API. Anthropic's cache duration measurement on Claude Fable 5.2, which compared the 5-minute prompt cache, the 1-hour prompt cache, and the 5-minute cache refreshed by `max_tokens: 0` requests, ran at that default. A Messages API request to Claude Fable 5.2 that doesn't set effort uses the same level. Defaults differ by model: Claude Opus 5.5's is `medium`.